An engineer on call for a trading system likes the idea of an agent that digs into faults, but she has one question: once it thinks it has found the cause, who makes the change? In the execution-investigation use case of Anthropic's guide "The AI Investment Firm", the agent's part ends with a proposal, and an engineer reviews it.

The sequence runs in order. When fills, latencies or P&L look wrong, an agent with read-only access to logs, tick data and configuration gathers the evidence. It ranks the likely causes. It then proposes a fix as a pull request for an engineer to review. For the on-call engineer, the suggested change arrives in that pull request, after the evidence gathering and ranking are done.